**Minimal register.js for a shader backdrop in a Claude Code mod**

*What does the JavaScript side look like? I have `glow.ts` written.*

Two hooks are needed: set the theme at session start, then draw at the `Backdrop` render site. That render hook fires for every mod's backdrop, so hand off any backdrop whose plugin or scene isn't yours.

```javascript
const STILL =
  '<svg xmlns="http://www.w3.org/2000/svg"' +
  ' viewBox="0 0 1 1" preserveAspectRatio="none">' +
  '<rect width="1" height="1" fill="#1a3a9c"/>' +
  '</svg>'

let warm = 0

export function register(on) {
  on('session.start', async ($, e, next) => {
    await $.theme.set({ backdrop: { scene: 'glow' }, overrideColorScheme: 'dark' })
    return next(e)
  })

  on('ui.render', { component: 'Backdrop' }, async ($, e, next) => {
    if (e.props.plugin !== $.plugin.name || e.props.scene !== 'glow') return next(e)
    const { Shader, Svg } = $.ui.resolve(e)
    return Shader({
      module: './glow.ts',
      values: { warm },
      children: [Svg({ source: STILL, alt: 'A dark blue background' })],
    })
  })
}
```

The `scene` is a name you pick. This runs in the Desktop app's Code tab on Claude Code v2.1.326 or later.